`advisor: {type: "enabled", model}` is an entry that goes inside the `multiagent` configuration in Claude Managed Agents. It gives the session an advisor that can be consulted mid-turn, meaning while a turn is still in progress. The entry has two fields, `type` set to `enabled` and `model`:

```
advisor: {type: "enabled", model}
```

Consultations with the advisor use consultation threads.